Code Mode is an experimental Claude Code feature in which Claude writes JavaScript to make several tool calls in one step. Asked to raise a retry limit, Claude on a supported model such as Claude Opus 5.5 might write this:

```javascript
const files = await $`rg -l "function retryPolicy" src`.text();
const target = files.trim().split("\n")[0];
await edit(target, "maxAttempts: 3", "maxAttempts: 5");
({ edited: target, tests: $`npm test -- retryPolicy`.nothrow() });
```

The code finds the file, edits it, and runs the tests. Its last line returns the file's path and the test output to Claude.